# Code review: a Claude Code marketplace entry with both common mistakes

A teammate proposes this plugin entry for `my-marketplace/.claude-plugin/marketplace.json`, the catalog file of a Claude Code plugin marketplace. The plugin's own `plugin.json` has the name `my-first-plugin`.

```json
{
  "name": "greeter",
  "source": "./../plugins/my-first-plugin",
  "description": "A greeting plugin to learn the basics"
}
```

The entry shows both causes behind most failed installs from a new marketplace: a path written from the wrong directory and mismatched names.

**Comment on `source`.** The `..` assumes that the path starts inside `.claude-plugin/`. Relative paths start at the marketplace root, here `my-marketplace/`, the directory that contains `.claude-plugin/`. Running `claude plugin validate` rejects this entry with a message beginning `Path contains "..": ./../plugins/my-first-plugin`.

**Comment on `name`.** The entry name is `greeter`, while the manifest name, the one in `plugin.json`, is `my-first-plugin`. The entry name builds the install id, so users would type `greeter@my-marketplace`, see it in `claude plugin list`, and find it as the key under `enabledPlugins` in their settings file. The manifest name would prefix the skills and be the name that `claude plugin details` expects. Anyone installing by the manifest name would get `Plugin "my-first-plugin" not found in marketplace "my-marketplace"`. Please use one name for both.

**Requested version:**

```json
{
  "name": "my-first-plugin",
  "source": "./plugins/my-first-plugin",
  "description": "A greeting plugin to learn the basics"
}
```